A reviewing agent that never saw how code was explored and iterated on is missing context, and so is a testing agent that was never told why implementation choices were made. Both gaps appear when feature writing, test writing and code review go to three different agents, because context is lost at every handoff and the agents must coordinate constantly. In "Building multi-agent systems: When and how to use them" (January 23, 2026), Anthropic names this split by type of work problem-centric decomposition and says it is often counterproductive.